Four tools should be ready before a platform builds its Enterprise Frontier Safeguards (EFS) storage on Google Cloud: the gcloud CLI (sign in using `gcloud auth login`), the `ant` CLI, `jq`, and Terraform at version 1.9 or newer. EFS is in beta. The bucket module arrives from the Anthropic account team after approval and is extracted with:

```bash
mkdir module && tar -xf download.tar -C module
```

Instructions for checking the extracted files are in `module/cms-setup/README.md`.